Customers of an online furniture shop paste product links into their messages, and the support lead wants to know whether the shop's agent may open them. Her developer checks `anthropic_beta_agents`, the data source for Claude Managed Agents in the Anthropic Terraform provider, which is in public beta. The read-only block that matters is:

```
items.tools.agent_toolset_20260401.configs.web_fetch.url_sources.user_input
```

It says whether URLs in the text of user messages may be fetched. Only two nested variants exist, `all` and `none`, and neither has attributes of its own. A null value means the setting was not set, which allows those URLs. The neighboring `server_tool_results` block, which covers results of the `web_search` and `web_fetch` tools, also offers `except` and `only` variants with lists of tools, but `user_input` has neither.